**Q: In commerce-agents, do I have to copy my whole shell environment into `options.env` when I configure the Agent SDK runtime?**

No. The Claude Agent SDK overlays `env` on the environment the process inherits, so you list only the platform variables. In Anthropic's commerce-agents repository, `make_options()` returns a pair, `(options, toolset)`. It comes from `shopping_agent_sdk` for the shopping agent and from `merchant_agent_sdk` for the merchant agent. Add your platform variables to `options.env` first, and only then open the client with `ClaudeSDKClient(options=options)`:

```python
from claude_agent_sdk import ClaudeSDKClient
from merchant_agent_sdk import make_options

options, toolset = make_options()
options.env.update({"ANTHROPIC_BASE_URL": "https://llm-gateway.internal.example"})
async with ClaudeSDKClient(options=options) as client:
    ...
```